# Troubleshooting: an organization starts returning 404 from the Security posture endpoint

**Symptom.** Your daily check, which compares the Compliance API's Security posture results with the attestation activities in your SIEM store, used to get a 200 for an organization. It now gets a 404 on several runs in a row.

**Possible causes.** The Security posture page may have been turned off for the organization. The organization might have been deleted. Your access, Security posture, or the endpoint might also have ended for it.

**What a person does, once.**

1. Ask someone with access to the Security posture page whether the page was turned off for that organization.
2. If it was not, contact your Anthropic representative.

**What the job does, regardless of cause.**

- Resolve the organization's placeholders, the records that stand in for what one of the two sources lacks, and resolve its open mismatches. Neither needs a review.
- Continue calling the endpoint for the organization.
- Reopen those placeholders and mismatches if a 200 comes back.

**A common mistake.** A 404 means the organization was not read on that run, which says nothing about whether an attestation is gone. Consider a row 10 placeholder, which covers an attestation shown in the response with no matching stored activity. Its ordinary resolution takes two runs in a row that do not show the attestation, and an unread run is not one of them. It also does not restart the count. A run that shows `not_evaluated` is treated the same way. Code that counts each 404 as a run without the attestation would resolve placeholders through the wrong rule and could raise reviews that the repeated-404 procedure does not call for.